**Q: Can I start self-hosted Claude Managed Agents on Kubernetes with open internet and tighten the sandbox network rules later without disruption?**

Switching later is disruptive, so decide before you run real sessions. The setting is `egress.mode` in `cma-values.yaml`, the values file for the sandboxes Helm chart, and its values are `closed`, `gateway`, and `publicInternet`. After a change to or from `closed` or `gateway`, existing sandboxes stop working. Replacing them deletes their `/workspace` files.

Your plan is affected either way, since moving from `publicInternet` to `gateway` or to `closed` counts as such a change. If you move an existing install to `closed`, let running sessions finish and copy the files that you need first.